**Q: Is Claude in Chrome limited to one particular plan? And is it something I have to install?**

Claude in Chrome is available to all paid plan subscribers, so it isn't tied to a single paid tier. It is a browser extension, and you need to install it before you can use it. After installing, you can try it on a task like comparing products: describe the products you are considering or open a few of their pages in tabs, log into Google Docs, and ask Claude to build a comparison table there.